**Q: Is it true the commercial-legal plugin notices when I keep approving the same exception?**

That's correct. The commercial-legal plugin in Anthropic's claude-for-legal repository includes an agent called `playbook-monitor` that watches for patterns. A deviation is a contract term that departs from your playbook, the positions recorded in your practice profile. If you approve the same deviation five times, the agent proposes updating the playbook to match how you actually practice. It makes a proposal: pending playbook updates are approved or rejected with `/commercial-legal:review-proposals`. The profile template carries the matching settings:

```
pattern_threshold: 5
lookback_months: 12
```